The RT (Request Tracker) plugin for Claude, an MCP server in the Claude marketplace, lists five kinds of work that it supports against a live RT instance. It searches tickets with TicketSQL, reads ticket details and history, creates and updates tickets, adds comments and replies, and looks up queues and users. Access to the RT instance goes through the REST2 API.